`mcpFileUploadsEnabled` covered more destinations from Claude Desktop v20.10192.0 (2026-12-29) in third-party (3P) deployments. Where it was `true`, Claude could also attach files to Gmail messages and save files to Google Drive. Saving to OneDrive and SharePoint worked under one further condition: the organization hosted the Microsoft 365 connector itself.